After a teammate drops a different version of the Zoom Windows Meeting SDK into the project, a build engineer wants a quick list of every callback that the app must now define. Reading each header by hand would take too long.

A text search answers it. Required methods in the SDK are pure virtual, so their declarations end with `= 0`. The Virtual Method Implementation Guide in the partner-built Zoom plugin, in Anthropic's knowledge-work-plugins repository, gives these commands:

```bash
# Find all pure virtual methods (ending with = 0)
grep "= 0" SDK/x64/h/*.h

# Find methods in specific interface
grep "= 0" SDK/x64/h/auth_service_interface.h
grep "= 0" SDK/x64/h/meeting_service_interface.h
```

The first command searches the `.h` files in `SDK/x64/h`. The other two narrow the search to the authentication header or the meeting header. The guide warns that different SDK versions have different required methods, so she compares the output with the team's listener classes.